Priyanka leads a six-person backend team whose bug reports all arrive in Slack. Each report means copying details out of the thread, finding someone to reproduce the problem, and waiting for a fix to show up for review. She wants the work to begin where the report already sits.

Claude Tag suits this job. It takes a bug report from Slack to a draft pull request, which is a proposed code change opened for review. For engineering teams it covers reproducing the issue, watching a bug channel for new reports, digging for a root cause, and following a pull request's CI checks to green.

Priyanka starts each job by posting a message to `@Claude` in the channel or thread where the bug lives. That channel must have a code connection such as GitHub, so that Claude can read the repository and open draft pull requests.